A trainee at a trading firm has to fill in the details for an upcoming shipment: the right port, the right company, a correct address and a goods code. He asks a colleague whether Claude has a plugin with lookups for that sort of information.

His colleague points him to Flexport in the Claude marketplace. Its listing says it helps users search logistics reference data, and it has five network search tools, all sharing the prefix `network_search_`:

```
network_search_addresses
network_search_company_entities
network_search_google_addresses
network_search_hs_codes
network_search_ports
```

Two of the five have addresses in their names, and the other three name company entities, HS codes and ports. The trainee can add the Flexport plugin from claude.com/marketplace/plugins/flexport with the "Add to Claude" option.